**If we enable Tenant Restrictions, I'm worried we'll have to redo how our API keys authenticate and that people will be locked out of Claude at home. True?**

Neither worry applies, because Tenant Restrictions are backward compatible. The feature, available for Enterprise plans and Console organizations, takes effect through a header that your network proxy injects into requests to Claude, and networks without Tenant Restrictions configured see no impact.

Standard authentication continues on unmanaged networks, so someone connecting from one signs in as before. Existing API key authentication remains unchanged too. On the restricted network itself, API key requests are still subject to the allowlist: access from an organization that isn't listed in `anthropic-allowed-org-ids` is blocked.